# Which MCP Inspector client should you log in from?

The MCP Inspector offers a web client, a command-line client (CLI) and a terminal interface (TUI). Each runs the complete MCP authorization flow, and the tokens are shared on disk, so the client that performs the login does not have to be the one you work in afterward. These situations help you choose.

**Your identity provider requires pre-registered redirect URIs, and you work in a terminal.** Use the CLI or TUI, after registering `http://127.0.0.1:6276/oauth/callback`. That single entry covers both clients and can be reused. It belongs to a dedicated loopback listener, so a web Inspector can keep running alongside it.

**Your browser runs on a different machine from the CLI or TUI.** The callback listener must bind a loopback host, which leaves two options. You can forward the callback port to the browser's machine, or you can complete the login in a web Inspector instead. For the second route, `--print-handoff` prints a `portForwardCmd` for the web Inspector's ports.

**Your registration lists another same-origin path for the web app.** A Client ID Metadata Document might register `/callback`, for instance. Set that path under **Client Settings → OAuth Redirect → Callback path**, and the web client sends and listens on `<origin><path>`. The choice is stored in `client.json` as `oauthCallbackPath`.

**You expect authorization challenges in the middle of a session.** A mid-session challenge is a server's refusal of one request on a connection that is already open. The clients finish differently: the CLI retries the refused request automatically, while the web client asks you to retry the action yourself.